**Q: Console or API for creating EFS user profiles? We're a C# shop with a mix of customer types.**

Both routes create a user profile and mark it as eligible for Enterprise Frontier Safeguards (EFS). The Claude Console route requires an Organization Admin. The API route works from your own code.

The choice is made for you with one customer type: anyone who buys API access from your platform. Create those profiles with the API, since the Console can't set `access_type`. In C# that field is `AccessType`, the same spelling as Go, while Java and PHP call it `accessType`. Your other customers can go through either route.